The inline multiple-choice card in the Code tab of Claude Desktop arrived in v1.15200.0 on 2026-06-23. When Claude asked multiple-choice questions, the card let the user pick an option and step through each question, and the choices were then sent together as a single reply. For Cowork, v1.15200.0 added the ability to delete sessions from three places: the sidebar, recents, and the Spaces views.